**Q: Our tooling fetches a Managed Agents agent, reads its version, and then passes that version to the update call. I was told the version is mandatory. Can we drop the fetch?**

You can. In the Claude Managed Agents API (beta header `managed-agents-2026-04-01`), `agents.update` treats the agent's current version as an optional concurrency key rather than a required one. Leave it out and the update needs no version round trip, meaning no extra read just to learn the current number. You may still pass the version when you want it to act as a concurrency key. In a multiagent team, also remember that a coordinator's roster pins each child agent to the version that was current when the coordinator was created, which matters when you later update a child.